**Scope of a history-management audit**

A history-management audit for the Claude API's preserved thinking looks for every path that shortens, summarizes, reorders or rewrites messages already sent. It includes sliding windows, keep-last-N, client-side summaries, "micro-compaction" of old tool results, media caps and context-length recovery after an error. It also records whether any turns are replayed verbatim after a summary, since that decides which fix recipe applies. The check, active on models such as Claude Fable 5.1, doesn't count the API's own threshold compaction or context editing as edits.